`rouge_eval.py` is a custom evaluation script in the summarization guide of Anthropic's claude-cookbooks repository, where it runs as part of a Promptfoo suite. It implements the ROUGE score, short for Recall-Oriented Understudy for Gisting Evaluation. ROUGE assesses the quality of summarization by comparing it to reference summaries. The script sits alongside two other custom evaluations, `bleu_eval.py` and `llm_eval.py`.